One `user` message, the model ID `"claude-opus-5-6"` and a `max_tokens` value of 1024 make up a first request to Claude Opus 5.6 on Claude Platform from either TypeScript or Python. The method that takes them is `client.messages.create`, found in the Anthropic TypeScript SDK (npm package `@anthropic-ai/sdk`) and the Anthropic Python SDK (pip package `anthropic`). The TypeScript version uses `await`, neither client constructor is given arguments, and both read `message.content`.

```typescript
import Anthropic from "@anthropic-ai/sdk";

const client = new Anthropic();
const message = await client.messages.create({
  model: "claude-opus-5-6",
  max_tokens: 1024,
  messages: [{ role: "user", content: "Suggest a name for a bakery." }]
});
console.log(message.content);
```

```python
import anthropic

client = anthropic.Anthropic()
message = client.messages.create(
    model="claude-opus-5-6",
    max_tokens=1024,
    messages=[{"role": "user", "content": "Suggest a name for a bakery."}],
)
print(message.content)
```